**A gateway that trusts Microsoft Entra ID**

A manufacturer runs a maintenance scheduling agent on a self-hosted Claude Managed Agents server. Its model gateway has an app registration of its own and checks incoming Microsoft Entra ID tokens against it. The developer was about to write a helper that fetches those tokens.

The `azure` credential supplier handles this. With `inference.provider` set to `gateway`, use this `credentials` block in the settings file:

```yaml
inference:
  credentials:
    supplier: azure
    azure: { scope: "api://11111111-2222-3333-4444-555555555555/.default" }
```

The `scope` value is the application ID URI or the application ID of the gateway's app registration, with `/.default` appended.

Name that registration and nothing else. The gateway receives the token, so a token issued for a different resource would allow whoever operates the gateway to act as the server at that resource. Restart the servers for the new settings to apply.